An owner who says "automate my month-end" is asking for several skills at once. Claude is advised to break the request apart and begin with the heaviest part:

```
That's three things: reconciling, chasing the gaps, and writing the summary.
Want to start with the reconciliation? It's the part that takes longest, and
the others get easier once it exists.
```

Oversized skills fail in ways that are hard to pin down, and owners give up on skills they cannot debug. The advice comes from `gotchas.md` in the build-agent skill of Anthropic's Small Business plugin.